A read-only failure on a commit in a sandboxed Claude Code session can come from the worktree: from 2.1.323, on macOS and Linux, the session must have been started in that worktree or given it, and being inside the project is no exception. `git worktree add`, `move` and `remove` are blocked likewise. Two `glab` forms have to be run outside the Bash sandbox, the first when it carries neither `--global` nor `--host`:

```
glab config set
glab config edit --local
```

Both restrictions are listed in the Claude Code changelog for that release.